**Q: In the Find Your Great connector for Claude, my strengths and growth areas would be under Plans & Goals, wouldn't they? That sounds like the development stuff.**

Those belong to a different scope, called Patterns. The Find Your Great connector splits what Claude can read into scopes, which are data categories that you grant on the consent screen. Patterns covers recurring strengths, growth areas, reputational traits and the dated moments that evidence them. Plans & Goals covers team goals, development plans and personal narratives. A question about a growth area that keeps recurring falls under Patterns, while a question about your development plan or a team goal falls under Plans & Goals.